**Known gaps in sec-default's tool and agent holds**

The sec-default mod ships inside Claude Code and keeps parts of an organization's setup out of reach of the `user` tier, where a person's installed plugins run. Its README lists what some holds leave over.

*Forked agents.* At `agent.report`, the mod skips the user tier when the subject's provider is one of the organization's tiers. A fork of an organization's agent reads as `core`, however, so its report passes through a person's plugins.

*A person's skill pointing at an organization's agent.* For a forked skill or command, `provider` is that of the skill or command. A person's own whose `agent:` names an organization's agent therefore reads as `user` at `agent.report`, and the event does not continue past the user tier.

*Built-in tools inside an organization's agent.* At `tool.offer`, the aim is that a person's plugin cannot keep from a model a tool it could not take off the tool pool. The `provider` there is the tool's, so a person's plugin can still withhold a built-in tool from the model within an organization's agent.

*A look-alike marketplace.* At `tool.register`, a `user`-tier plugin keeps its name when its `<name>@<marketplace>` id is turned on in managed `enabledPlugins`. Someone who registers their own marketplace under the organization's marketplace name obtains an equal id and the exemption. That plugin gets what every plugin had before the hold existed. `strictKnownMarketplaces` in managed settings closes the gap today by allowing no other marketplace source.

*Reseating mid-session.* This gap works against the organization. The mod learns a plugin's id when the plugin is admitted, so when a load seats the mod afresh and other plugins stay seated, the organization's own `user`-tier plugin is refused its name. A session restart ends the refusal.